The Claude Console handles the Claude Platform side of customer-managed encryption key (CMEK) setup with Google Cloud KMS in three stages. First you add the key, giving it a display name, choosing Google Cloud KMS if a provider is requested, and pasting its full resource name. Second you verify it. Third you attach it to a workspace, and that attachment can't be reversed. The Admin API is available for scripting this part instead of clicking through it.